Each of a ferry operator's 140 terminals has its own booking server, and all of them accept the same token. The developer listed every hostname in one request and got `400` back with no error code.

The request added a credential to a Bundle through the Claude Tag API, which is in beta for Claude Enterprise organizations only. A credential's lists have fixed sizes, and going outside them produces that response:

- `allowed_hosts`, the hosts that get the credential: 1–100 entries.
- `path_prefixes`, the paths that get it: up to 8 entries, each at most 128 bytes.
- `headers` on a `bearer` credential: 1–16 entries.

Because the terminals share a parent domain, one wildcard entry such as `*.example.com` replaces the long list. It matches every host under `example.com` at any depth, but `example.com` itself needs its own entry.